Oleg is sketching a data model for a tool that shows what a research agent has remembered. He is unsure what he will get back when he fetches one saved item on Amazon Bedrock: a chat message, a binary file, or something else.

The Claude API's Retrieve a Memory endpoint on Amazon Bedrock, `GET /anthropic/v1/memory_stores/{memory_store_id}/memories/{memory_id}`, returns a `BetaManagedAgentsMemory` object. That object represents a text document located at a path inside a memory store. Oleg can model each item as text with a location: `path` says where the document sits, `memory_store_id` says which store holds it, and `content` holds the text.

He should allow `content` to be empty in his model, because it is `null` when the response uses `view=basic`. The documented example request carries the beta header `anthropic-beta: managed-agents-2026-04-01`.